A session in Claude Managed Agents is underway with a memory store (public beta) attached, and the agent's attempt to save a new note to it is rejected even though the attachment is still in place. One explanation is that the store was archived after the session attached it. Sessions that were already attached keep the attachment, while the store refuses any new memory writes. This is the defined effect of the `archive` operation, which has no unarchive counterpart.